Reading the whole review log over coffee has become a chore for Anselm, an operations engineer, and he wants a monitor to page him only when something needs attention.

The Claude Cookbook's `scheduled_review.py` (Claude Agent SDK for Python) prints marker lines for this purpose. A completed run exits 0 with `VERDICT: ok` or `VERDICT: concerns`, plus `REVIEW-RUN-COMPLETE: cold` (a fresh review) or `REVIEW-RUN-COMPLETE: resumed` (a continued session). A failed run never prints a verdict. The recipe's crontab entry appends `REVIEW-RUN-EXIT: <code>` on a non-zero exit, where 99 marks a skipped overlapping run.

His rules include alerts on:

- `VERDICT: concerns`
- any `REVIEW-RUN-EXIT` code other than 99
- a missing completion line with no 99 skip explaining it

Greps should be anchored at the start of the line. Finding text is clipped onto indented lines, so a marker only ever begins its own.

```bash
grep '^VERDICT: concerns' /srv/reviewer/review.log
```